Cost estimates for Claude Haiku 5.5 need two fresh inputs: new token counts and that model's own prices. Counts measured on Claude Haiku 4.5 should not be reused, since the same text yields more tokens on Claude Haiku 5.5. Count each prompt again with the new model ID:

```json
"model": "claude-haiku-5-5"
```

Then apply Claude Haiku 5.5's prices, keeping in mind that they are higher for long prompts.